**Q: If nobody can say what the individual numbers in an embedding mean, how can they help my Claude RAG app find the right passage?**

They help because the system compares them rather than reading them. A text embedding is a list of numbers representing the meaning of some text. Its individual values are opaque, but it captures semantic meaning in a way that allows mathematical comparison between different pieces of text. A RAG (retrieval-augmented generation) system relies on this property: it compares the embedding of the user's question with the embeddings of the document's chunks to determine similarity, and that identifies the most relevant chunks. Those chunks are what you place in the prompt for Claude along with the question.